Permissions may cause a direct write to the Cowork outputs folder to fail, which is why a plugin archive is always built in `/tmp/` and copied over afterward. One command line does both steps and produces a zip archive with the `.plugin` extension:

```bash
cd /path/to/plugin-dir && zip -r /tmp/plugin-name.plugin . -x "*.DS_Store" && cp /tmp/plugin-name.plugin /path/to/outputs/plugin-name.plugin
```

Anthropic's create-cowork-plugin skill gives Claude this command for the packaging step of Phase 5, Review & Package.